After compiling a Rust weather program on her MacBook, event planner Sofia starts it by hand in a terminal and wonders why Claude never uses it. The app has not been told that the program exists.

The program is a Model Context Protocol (MCP) server, and Claude for Desktop launches such servers itself once they are registered. On macOS or Linux, a compiled Rust server is registered in `claude_desktop_config.json` by giving it a name under `mcpServers` and setting `command` to the binary's absolute path:

```json
{
  "mcpServers": {
    "weather": {
      "command": "/ABSOLUTE/PATH/TO/PARENT/FOLDER/weather/target/release/weather"
    }
  }
}
```

This entry tells Claude for Desktop two things: there is an MCP server named "weather", and it is launched by running the compiled binary at that path. Sofia edits `~/Library/Application Support/Claude/claude_desktop_config.json` (on Linux it is `~/.config/Claude/claude_desktop_config.json`), saves it, and restarts the app.